**A short lag after a channel changes**

Rafael administers Slack for an architecture firm. He turns a public project channel private and, seconds later, a designer asks Claude to remember a drawing convention. Rafael assumes it can only land in that channel's own notes.

That assumption may not hold yet. In a private channel, Claude Tag saves only to that channel's notes, while in a public channel it can also save workspace notes, which it reads in every channel in the workspace. When a public channel becomes private, or when a guest joins a channel, the limits on memory don't take effect immediately. They apply once Claude receives the change from Slack and finishes processing it. Until then, Claude can keep following the earlier rules.

If a workspace note from that channel shouldn't stay shared, Rafael can ask an Owner to delete it from the workspace's memory files in Claude Tag admin settings.